**Q: When companies test a Claude model before launch, they don't rely only on benchmark numbers, correct?**

Correct. Anthropic's February 9, 2026 article on Claude Opus 4.6 early access says teams watch two things once testing is underway: how the model scores on their benchmarks, and how it feels in practice. The article holds that both matter and that they don't always tell you the same thing. Harvey, bolt.new, Shopify and Lovable each began testing Claude Opus 4.6 in a different way, depending largely on what they were building. Anthropic reported one instinct common to all four teams, which was to throw their hardest problems at the model first.